**I've been sending `server-side-fallback-2026-06-01` with a `fallbacks` array on the Claude API. Can I keep that beta if I switch to `"default"`?**

No. The `"default"` value needs `server-side-fallback-2026-07-01`. The array form accepts either beta, so moving to the newer one covers both forms:

- `"default"`: `server-side-fallback-2026-07-01`
- Array: `server-side-fallback-2026-07-01` or `server-side-fallback-2026-06-01`

Server-side `fallbacks` are a beta on the first-party Claude API. Amazon Bedrock, Vertex AI and Microsoft Foundry don't support them. Claude Platform on AWS is unconfirmed, since the feature's docs page doesn't name it, so use the SDK middleware there.